**Files over the limit**, located under **Check files** in the beta file checks of Inference hooks for Claude Enterprise, determines the outcome for a covered file that exceeds the organization's size limit. **Block**, the default, refuses the file, except in shadow mode or outside the rollout percentage. **Allow with no check** passes it with no file frame, so the AI security server gets no file verdict request for it. Under that option, a member can skip the check by making a file larger than the limit.